A developer at a language-tutoring startup writes an onboarding script that invites new hires to the company's Claude Console organization. It authenticates with an API key, and each invite fails with a 403 whose `error.details.error_code` is `api_key_sensitive_actions_disabled`.

Inviting someone (`POST https://api.anthropic.com/v1/organizations/invites`) is a sensitive action in the Claude Admin API. That label covers requests that can change who has access, weaken the organization's protections, or move its data. By default, no type of API key can perform them, so swapping in a different kind of key doesn't help.

The script should send an access token with the `org:admin` scope. Such a token is short-lived, which limits the harm of a leak. The developer also needs to unset `ANTHROPIC_API_KEY`, because the SDK and the `ant` CLI send the key when both credentials are set.